Priya is writing the first lines of a C++ program that will join video sessions on Windows, and she wonders whether setup differs depending on the feature she later adds. According to the Zoom plugin's samples reference, it does not: all Zoom Video SDK Windows samples initialize the SDK with the same pattern.

```cpp
IZoomVideoSDK* sdk = CreateZoomVideoSDKObj();
ZoomVideoSDKInitParams params;
params.domain = L"https://zoom.us";
params.videoRawDataMemoryMode = ZoomVideoSDKRawDataMemoryModeHeap;
sdk->initialize(params);
```

The first line creates the SDK object. A `ZoomVideoSDKInitParams` value then carries two settings: the domain, `L"https://zoom.us"`, and the memory mode for raw video data, `ZoomVideoSDKRawDataMemoryModeHeap`. Passing that value to `sdk->initialize(params)` completes the setup. Because the pattern is shared, Priya can write it once and recognize it in whichever sample she reads next.